Sofia works at an agency where the Claude Code VS Code extension connects through Amazon Bedrock. A coworker on a personal claude.ai plan showed her colored bars of remaining usage, and she can't find anything like them. What she actually needs is to know what a debugging session cost.

Her sign-in has no plan limits, so the bars don't apply. For sign-ins of that kind, such as an API key or a third-party provider like Bedrock, typing `/usage` in the chat panel's prompt box opens a dialog with the current session's cost and its token usage.

Plan limit bars and the breakdown of what counts against them appear only for claude.ai subscription sign-ins. For Sofia, the session cost and token figures in that same `/usage` dialog answer her question.